**`ANTHROPIC_DEFAULT_OPUS_MODEL`, `modelOverrides` and safety-related model switches**

`ANTHROPIC_DEFAULT_OPUS_MODEL` and `modelOverrides` are two ways to pin an Opus model in a Claude Code session. Version 2.1.284 (September 28, 2026) changed how safety-related model switches worked in sessions pinned with either one. On the Anthropic API, the API began picking the model to switch to for each kind of flag, and the pinned model was no longer the one used for that switch.